# How Zoom SIP Connected Audio scopes are named

Zoom endpoints for internal call-out countries, internal numbers, SIP trunk configuration, SIP trunks and trunk numbers share one family of granular OAuth scopes in the Zoom plugin's `granular-scopes.md`. The plugin is a partner-built Claude plugin in the anthropics/knowledge-work-plugins repository. The matching resource names are `callout_countries`, `internal_numbers`, `settings`, `trunks` and `numbers`. Each listed scope ends in `:admin` or `:master`, never in the bare resource name, and each begins with `sip_connected_audio:`.

```
sip_connected_audio:read:settings:admin
sip_connected_audio:delete:callout_countries:master
```